**Picking a tool for a nightly job that has to see every member of our Anthropic organization. Will I be writing paging logic by hand whichever way I go?**

Only if you choose raw HTTP. The Admin API, which manages your organization under `/v1/organizations/*`, returns its lists in pages. Anthropic's SDKs for Python, TypeScript, C#, Go, Java, Ruby and Rust can all request the following pages for you, and so can the PHP SDK from version 0.55.0. Look for these methods under the SDK's beta organization accessor (`client.beta.organization` in Python spelling).

A curl call such as `GET /v1/organizations/users?limit=10` behaves differently. It delivers one page per request, and following the cursor to the next page is your script's job. For a job that must not miss anyone, an SDK's auto-paging saves you that loop.